To see how all the tested mixes of model, effort and thinking compare, a reader of a measured Claude API latency search report turns to the results part, where a plot or a table covers each of them. The search, which weighs many changes on an eval, sweeps those three settings together rather than separately. Each resulting mix is called a configuration, and the results display must include every configuration.